**Q: My phone is a few years old and I haven't updated it in ages. Will the Claude home screen widget even work on it?**

That depends on which version of Android the phone runs. The Claude Android widget is available on Android 8.0 Oreo and above, so a device on Oreo or any later release meets the version requirement. A phone still running something older than 8.0 falls outside the supported range. Check your Android version number first. If it reads 8.0 or higher, you can add the widget by touching and holding an empty spot on the home screen, tapping "Widgets", choosing "Claude", and dragging it into place.